"We have a backup model now, so why did I get a no?" asks a tester of a fireworks-display planning assistant. The TypeScript backend sends `claude-fable-5-2` requests with a second model configured, and the release notes she wrote promised an answer every time.

That promise goes too far. The Claude API's beta `fallbacks` parameter re-runs a request that Claude Fable 5.2 declined on policy grounds, but the fallback model makes its own decision and can refuse as well. A final response with `stop_reason: "refusal"` means the whole chain refused, so the app still needs a path for it:

```typescript
const response = await client.beta.messages.create({
  model: "claude-fable-5-2",
  max_tokens: 16000,
  betas: ["server-side-fallback-2026-07-01"],
  fallbacks: [{ model: "claude-opus-4-8" }],
  messages: [{ role: "user", content: "Plan a ten-minute finale." }],
});

if (response.stop_reason === "refusal" && response.stop_details) {
  console.log(`Whole chain refused: ${response.stop_details.explanation}`);
}
```